**Questions and answers about Gabbiere, a Claude marketplace plugin by GLP Labs**

**What comes with Gabbiere?**
One component is listed. The "What's included" part of the plugin's marketplace listing names `register.tsx` and labels it a hook, which is the component type given for it. That hook is the whole of the listed contents.

**What is the plugin described as doing?**
Its listing presents it as showing what the AI is doing, in plain words, under every action. This wording is the tagline, the short description that sits directly below the plugin's name.

**Why does Italian text appear on the listing?**
The tagline is given in two languages. After the English version comes the Italian one, which reads "Cosa fa l'AI, in parole semplici, sotto ogni azione" and says the same thing.

**Who makes it, and what does "Verified" mean?**
GLP Labs is the maker. Gabbiere carries the Verified developer tier, a marketplace label for plugins that come from developers whose identity Anthropic has verified.

**Which category is it in?**
Gabbiere belongs to the "Claude history" category of the Claude marketplace.

**How is it added?**
The listing, at claude.com/marketplace/plugins/gabbiere, has an "Add to Claude" link that opens in a new tab.